The final turn of a conversation can finish before the summary requested alongside it does. A program that stores or resumes the history at that point would lose the summary still in transit. The remedy is to wait for the outstanding request and make the swap first. With the Anthropic Python SDK and a `ThreadPoolExecutor`, that means calling `pending.result()` on the request's `Future` whenever `pending` is not `None`, swapping the block in, and then calling `executor.shutdown()`. This is the closing step of a background compaction loop, a beta pattern on the Claude API.